A nightly job at a bike-rental company submits the day's customer reviews to Claude for tagging. The developer has the submission working and now needs the program to hold off until everything is processed before it reads answers. With the Message Batches API in the Anthropic C# SDK, waiting is done by polling. The batch object returned by `client.Messages.Batches.Create` has a `ProcessingStatus`, and the code loops while that value is not `"ended"`. Each pass pauses, for example for 60 seconds, and then refreshes the object with `Retrieve`.

```csharp
// client is an AnthropicClient; batch came from client.Messages.Batches.Create
while (batch.ProcessingStatus != "ended")
{
    await Task.Delay(TimeSpan.FromSeconds(60));
    batch = await client.Messages.Batches.Retrieve(batch.ID);
}
```

Assigning the retrieved object back to `batch` gives the loop condition the latest status to test. After the loop exits, the job reads the tags through `client.Messages.Batches.ResultsStreaming(batch.ID)`.